Whether a service has issued a new key, moved to another host, or just needs a clearer label, the stored credential can be changed in place. Claude Tag Bundles hold such credentials so that Claude can use outside services from Slack. Have the secret available before certain changes, because adding a host, for example, must send it along with the request. Rotating the secret and changing the name, hosts, or paths all go through the credential `update` operation of the Claude Tag API (beta; Claude Enterprise organizations only).